On a freshly created Mac virtual machine, a data analyst is about to set up an agent demo and assumes the interpreter already on the system is enough.

For the computer-use-best-practices quickstart in Anthropic's anthropics/claude-quickstarts repository, it is not. The project requires Python 3.11 or later, while the `python3` that ships with macOS is 3.9 and will not work. She must install a newer interpreter first, for example with `brew install python@3.13` or the installer from python.org, and then use that interpreter to create the virtual environment:

```bash
python3.13 -m venv .venv
source .venv/bin/activate

python -m pip install --upgrade pip
python -m pip install -r requirements.txt
```

If she installed a different 3.11+ version, she replaces `python3.13` with that interpreter's name.